**Q: Finance wants a per-request count of web lookups from our Claude chatbot. Does the Messages API report that number anywhere, or must I tally blocks myself?**

The API reports it. A Messages API response that used the web search tool includes the count in `usage.server_tool_use.web_search_requests`, in the same `usage` object as `input_tokens` and `output_tokens`. A response with one search looks like this:

```json
{
  "usage": {
    "input_tokens": 6039,
    "output_tokens": 931,
    "server_tool_use": {
      "web_search_requests": 1
    }
  }
}
```

Log that field next to the two token counts. Web search usage is charged in addition to token usage, so a cost report built from tokens alone leaves the searches out.